Legacy ZDR appears in the data handling terms of Claude Managed Agents (beta, on the Claude API and Claude Platform on AWS) under zero data retention only. It makes self-hosted Managed Agents the exception to a ZDR status that is otherwise "Not eligible". HIPAA is a separate item. Its status is also "Not eligible", it has no stated exception, and it applies to all Managed Agents sub-features.